**An unfamiliar folder in the session's config**

While debugging, Noah finds scripts under `hooks/.ccr-launcher/` in a session's config directory. They aren't mentioned in `settings.json`. He copies his own lint script into `~/.claude/hooks/.ccr-launcher/` on the host, and it never shows up in a session.

That subdirectory is reserved. In Claude Code self-hosted environments (public beta on Team and Enterprise plans), from Claude Code v2.1.229, the runner writes hook scripts supplied by Anthropic's control plane there. It registers them in a separate settings file passed to the session with `--settings`, which is why the seeded `settings.json` doesn't list them. That file and the operator's scripts at `hooks/<name>` are left untouched.

The runner recreates the reserved subdirectory for each session and doesn't seed host content from `~/.claude/hooks/.ccr-launcher/`. Noah moves his script up to `~/.claude/hooks/`, registers it in `~/.claude/settings.json`, and restarts the runner.